**Undoing a permissions change that went wrong**

On Monday, Tomás moved the sales and support staff at his insurance brokerage onto team-specific permissions in Claude Enterprise. By Tuesday it was clear that groups had been matched to the wrong roles, and people were missing tools they relied on.

Role-based permissions have a rollback path. Tomás first turns off any organization-level features that he enabled as part of the migration. Next he changes the affected members from "Custom" back to their previous built-in role, for example User. They immediately regain the static permissions of that role, and custom role permissions stop applying to them. He can then fix the roles and groups and migrate those members again. A member list exported as a CSV from Organization settings > Members before the migration serves as a reference for restoring access.